When a prompt that a Claude Code mod had queued disappears after the user presses Esc, it was dropped, and the mod has to resend it. The sign is the string `was removed from the queue before it ran`, found in the `drop` field that `$.prompt.submit` resolves with or in the error that `$.command.run` rejects with. Retry from `turn.complete`; retries stay refused until the user's next input. Declare `pendingText` and `submitPrompt` above the mod's `register` function and put the hook inside it.

```javascript
let pendingText = null

async function submitPrompt($, text) {
  let reason
  try {
    const result = await $.prompt.submit({ text })
    reason = result?.drop ?? ''
  } catch (error) {
    reason = String(error?.message ?? error)
  }
  if (reason.includes('the session was stopped and nobody has sent input since') ||
      reason.includes('was removed from the queue before it ran')) {
    pendingText = text
  }
}

on('turn.complete', async ($, e, next) => {
  if (pendingText !== null) {
    const text = pendingText
    pendingText = null
    submitPrompt($, text)
  }
  return next(e)
})
```